A lead-research tool fills in company profiles with a Claude agent. Every job in last night's batch succeeded, yet a couple of obscure companies consumed a large share of the bill. The developer suspects a bug.

The pattern can appear with nothing broken, because spend gathers in the tail, the hardest tasks of a workload, even when no task fails. Anthropic saw it on a 20-problem run of the WideSearch benchmark: two problems carried 43% of the spend, while the cheapest half accounted for 10%.

The developer should rank jobs by cost and compare models on the hardest tenth. Claude Platform's multimodel strategies, which bring a second model into a workload as an advisor or an orchestrator, exist for this shape of bill. They put frontier intelligence on the hard tail without paying frontier rates for the remaining jobs.